The maintainer of a busy open-source library sorts new issues by hand every morning and runs routine upkeep whenever she remembers. Her repository is on GitHub, while her day-job team hosts its code on GitLab and has similar chores. Claude Code has an integration for each. The GitHub Actions integration runs Claude in the CI pipeline, the automated jobs attached to a repository, and it is meant for automated PR reviews, issue triage, and scheduled maintenance. The GitLab CI/CD integration does the same for GitLab, providing CI-driven automation there. She should pick by host: GitHub Actions for the library, GitLab CI/CD for the work projects. In both cases Claude runs as part of the pipeline, so the triage and upkeep no longer depend on her opening a terminal.